# Code Review: Search Result Blocks for a Help Center Assistant

**Context:** a Python app searches a store's help center, then sends the matching articles and the customer's question to Claude through the Claude API. Each article goes in a search result block so that Claude can cite it.

**Submitted code**

```python
returns_article = {
    "type": "search_result",
    "source": "help.example.com/returns",
    "title": "How to return an item",
    "content": [
        {"type": "text", "text": "Start a return from the Orders page. Returns are free."}
    ],
    "citations": {"enabled": True},
}

refunds_article = {
    "type": "search_result",
    "source": "help.example.com/refunds",
    "title": "When you get your refund",
    "content": [
        {"type": "text", "text": "Refunds arrive within 5 business days."}
    ],
}

question = "How do I return an order? Please cite your sources."
```

**Looks good: the block structure.** `returns_article` has all five fields: `type` set to `"search_result"`, the article's web address in `source`, its name in `title`, its text as a list of text blocks in `content`, and the `citations` setting.

**Must fix: `refunds_article` has no citations setting.** Claude cites a search result only when citations are enabled on it. The effect here is worse than a missing link, because the Claude API returns an error when some search results have citations enabled and others don't. Add this line to the second block, and to every block the app builds:

```python
"citations": {"enabled": True},
```

**Simplify: the question text.** "Please cite your sources" can be removed. With citations enabled on the blocks, Claude adds a citation by itself wherever its answer uses one of the search results:

```python
question = "How do I return an order?"
```

**Before merging:** confirm that the question and both blocks are sent together in one user message, which is how an app that searches first passes its results to Claude.